**Handling MCP discovery and connector failures**

When standard OAuth metadata discovery fails for an MCP server, Claude Code can be given a custom discovery URL, and the config option for it is `oauth.authServerMetadataUrl`. A different kind of failure, a claude.ai MCP connector breaking, now produces a notification instead of a silent disappearance from the tool list. Version 2.1.69 of Claude Code delivered both the option and the notification.